The developer of a helpdesk product wants a green "Connected" badge beside each business customer that has tied its account to Anthropic. She retrieves a user profile from the Claude API, searches the response for a linked flag, and finds none.

A Claude Platform user profile, the record that identifies one end customer's traffic, has no field reporting that it is linked to the customer's Anthropic organization. The end customer is the one who can see the link: the profile appears under **Linked accounts** in Anthropic's Verification Portal.

For support questions about linking, she can ask the customer to look at that page. For a badge driven by API data, the profile's `programs` field reports something different, namely which Anthropic programs apply to the profile. A program whose `status` is `active` applies.